When embedding vectors are normalized, a plain dot product already gives their cosine similarity, so no separate cosine formula is needed. SentenceTransformer returns normalized embeddings, and the Python code in the November 24, 2025 Claude Cookbook recipe "Tool search with embeddings" relies on this to measure how well each tool definition matches a query. One line, `similarities = np.dot(tool_embeddings, query_embedding)`, produces a similarity score for each tool in the library.